**I'm shipping a Swift app that calls Claude through Apple's Foundation Models framework. We already have a back end. How do I keep the API key out of the binary?**

Use `.proxied` authentication in the Claude for Foundation Models Swift package (beta, for the OS 27 betas). Requests go to the relay at `baseURL`, your own back end, which adds the Claude API credential on the server. The app therefore contains no key.

```swift
ClaudeLanguageModel(
  name: .sonnet5,
  auth: .proxied(headers: ["X-App-Token": "..."]),
  baseURL: URL(string: "https://api.example.com/claude")!
)
```

Every request carries the `headers` you supply, which lets the proxy authorize the caller. If your proxy needs no headers, pass an empty dictionary, `[:]`.